An afternoon-long debugging agent at a fintech startup reads huge log files and runs verbose test suites. Marcus notices it carries far more tokens late in the session than early on, though he had assumed each step began fresh.

In the Claude Agent SDK (Python and TypeScript), that growth is how the context window works. The context window is the total information available to Claude during a session, and it does not reset between turns, a turn being one pass through the agent loop. The system prompt, tool definitions, conversation history, tool inputs and tool outputs all accumulate.

Large tool outputs weigh heavily: reading one big file or running one verbose command can use thousands of tokens in a single turn. A long session with many tool calls, like Marcus's, therefore builds up significantly more context than a short one.